A yoga studio has asked its accountant, Lars, to help with billing as well as the books: looking up members, raising invoices, checking recurring plans. He wants to see which tools Claude would have for that side of the client's Square account.

The Numbers Game – Square plugin's tools for customers, invoices, orders and subscriptions include:

```
square_ar_aging
square_search_customers
square_create_customer
square_search_invoices
square_create_invoice
square_cancel_invoice
square_search_orders
square_list_subscription_plans
square_list_subscriptions
square_cancel_subscription
```

Lars sees that customers can be searched and created, invoices searched, created and cancelled, orders searched, and subscription plans and subscriptions listed, with a tool to cancel a subscription. Creating a customer or invoice and cancelling an invoice or subscription are changes inside Square, which the plugin always shows as a preview first and carries out only after he confirms.